`TryPickToolUse` picks out a tool use block, the content block in which Claude requests a tool, from a response in the C# SDK. Inside the loop of the beta tool runner for the Claude API, it is the first step in running a tool yourself. When the stop reason is not `tool_use`, or no such block exists, `continue` without touching state so the loop exits normally. Otherwise, execute the tool and wrap its output in a `BetaToolResultBlockParam`.

```csharp
await foreach (var message in runner)
{
    var toolUseBlock = message
        .Content.Select(block => block.TryPickToolUse(out var toolUse) ? toolUse : null)
        .FirstOrDefault(toolUse => toolUse is not null);

    if (message.StopReason != "tool_use" || toolUseBlock is null)
    {
        continue;
    }

    var toolResult = new BetaToolResultBlockParam(toolUseBlock.ID)
    {
        Content = await getWeatherTool.ExecuteAsync(toolUseBlock, default),
    };
}
```